**Input token cost of enabling Claude citations**

`citations.enabled`, set to true on `document` blocks in a Claude Messages API request, turns on citations, which link claims in the response to supporting passages. The setting causes a slight increase in input tokens. Two things account for it: additions to the system prompt, and document chunking, the step that divides a document into the smallest units that can be cited. The setting looks like this on each document block:

```json
{"citations": {"enabled": true}}
```